**Q: In the Browser Toolset Quickstart, which parts does the example driver handle and which come from the Anthropic SDK?**

The example driver in the Browser Toolset Quickstart (anthropics/claude-quickstarts) implements five tools:

- `navigate` goes to a URL and returns once the document is parsed.
- `read_page` reports headings, links, buttons and form controls, each with a `ref_N` reference.
- `left_click` clicks by ref or by coordinate.
- `get_page_text` and `wait` complete the set.

The driver also provides the `browser_state` report of its one tab. The SDK supplies the rest: the tool schemas, the URL checks that wrap your policy, the refusal of tools that the driver doesn't implement, and the tool runner.